**What exactly does Anthropic need from me to keep an MCP OAuth token fresh?**

*I'm comfortable with OAuth 2.0. I just want to know how renewal is configured for an `mcp_oauth` vault credential in Claude Managed Agents.*

Supply a `refresh` block inside `auth` with four fields: `refresh_token`, your OAuth `client_id`, `token_endpoint` and `token_endpoint_auth`.

```json
"refresh": {
  "refresh_token": "<refresh token>",
  "client_id": "<your OAuth client_id>",
  "token_endpoint": "https://api.notion.com/v1/oauth/token",
  "token_endpoint_auth": { "type": "none" }
}
```

This block turns on auto-refresh: Anthropic posts the `refresh_token` grant to the URL in `token_endpoint`. The `"none"` auth type shown here is for a public client without a secret. Getting the initial access and refresh tokens remains your job, and the method depends on the MCP server, so follow that server's documentation.